**The Config page at two levels in Claude for Government**

The Config page in the Claude for Government admin portal exists at both the tenant level and the organization level, and it works the same way at each. The list of settings is also identical, so a setting found on the tenant's page is found on an organization's page as well. An organization owner may still find that a particular setting is marked **Locked by your tenant**, in which case only a tenant administrator can change it.